**I inherited an S3 setup with fixed role names and a changed key. Delete and register again?**

*The Enterprise Frontier Safeguards (beta) bucket I took over has IAM roles such as `anthropic-efs-ingest`. Its default encryption key changed after activation. I read that the cure ends with registering the bucket again, so I was about to do that.*

Skip that route for this setup. When the roles have fixed names, as `anthropic-efs-ingest` does, don't register the same Amazon S3 bucket again. Get the setup file and create a new bucket with it for your customer-owned storage. The steps you read, which delete the External Storage, update the roles and key policy, and register and activate the same bucket again, describe using another key with IAM roles created with your own tooling.